**Checking my Marketplace setup for the Zoom plugin's Hello World Zoom App: the domain allow list takes only the ngrok hostname, with no `https://`, while the two URL fields take full URLs. Correct?**

Yes, that matches the quick start in the Zoom plugin (anthropics/knowledge-work-plugins repository). In the Zoom Marketplace, open your app, go to the **Feature tab**, then Zoom App, and fill in three values. The Home URL is the https URL of your ngrok tunnel. The Redirect URL is that same URL plus `/auth`. The Domain Allow List holds the bare hostname. Using the quick start's placeholder host:

- **Home URL**: `https://abc123.ngrok.io`
- **Redirect URL**: `https://abc123.ngrok.io/auth`
- **Domain Allow List**: `abc123.ngrok.io`

Replace `abc123.ngrok.io` with the host from your own ngrok tunnel in all three.